**Exposing app settings at a fixed URI**

To let a host read an application's configuration at `config://app/settings`, a Model Context Protocol (MCP) server registers a static resource. In Python's fastmcp this is a decorated function that returns a string, as shown in the `build-mcp-server` skill of the `mcp-server-dev` plugin:

```python
@mcp.resource("config://app/settings")
def get_settings() -> str:
    """Current application configuration."""
    return json.dumps(config)
```

The TypeScript SDK asks for four arguments: a name, the URI, a metadata object (`name`, `description`, `mimeType`) and an async handler. That handler takes `uri` and returns an object like `{ contents: [{ uri: uri.href, mimeType: "application/json", text: JSON.stringify(config) }] }`. The method that accepts them is `server.registerResource`.